A release manager is designing a nightly job in which Claude Code fixes flaky tests. A teammate suggests letting the job merge and deploy too, so that everything is finished by morning.

The recommended shape for an unattended Claude Code run stops short of that. Before leaving the task on its own, she should settle where the result goes and who signs off. The result should land in a defined place, such as a pull request (PR), a comment, or a summary. A person then approves the merge, the deploy, or anything else that can't be taken back. While no one is watching, Claude can build on a wrong assumption for the whole run without being corrected. In her design, the nightly job ends with a PR, and an engineer reads it and decides whether to merge.